A data engineer starts a long migration in the Code tab of Claude Desktop, walks off to a meeting, and worries that the laptop will doze off partway through. His workaround has been looping a muted video to keep the machine active.

Claude Desktop v1.46388.1, released 2026-09-04, added keep-awake for this case: the computer no longer idle-sleeps while Claude is working in the Code tab. The release included several controls. Under Settings > Claude Code, there is a "Keep computer awake while Claude works" setting and a "Keep awake on battery power" option, which matters when he leaves the charger at his desk. The session menu has a "Keep computer awake for this session" item for a single session. The app also shows a one-time notice after a long task.